`AnthropicException` is the parent of the exceptions that the Anthropic Java SDK throws for failed requests. What gets thrown is one of its subclasses, and the causes include a connection failure and an error response from the Claude API. The exceptions are unchecked, so the Java compiler does not force a `catch` block or a `throws` clause for them.

```java
try {
    Message message = client.messages().create(params);
} catch (AnthropicException e) {
    IO.println("Request failed");
}
```

On JDKs without `IO.println`, `System.out.println` takes its place.